Engineers at a spreadsheet add-on company like long explanations, so someone proposes that the triage agent write a full report for each incoming issue. The team wants to know how much more text that means before approving it.

Anthropic measured a similar request on Claude Sonnet 5 in August 2026. The memo instruction asked for six headed sections: problem summary, evidence, duplicate check, recommended label, next steps and confidence. It also said "Be thorough and explicit." Across three runs of a 20-issue triage job, it produced six times the output tokens of a two-line answer made of a LABEL line and a SUMMARY line. It cost 2.8 times a one-line answer.

The final-answer instruction in the prompt controls this choice. If engineers act mostly on the label and a sentence or two, the two-line format covers that need with about one sixth of the output.